# Questions admins ask about the self-hosted Agent Proxy

The self-hosted Agent Proxy is a public beta proxy that you run in your own network. It lets Claude Code sessions on self-hosted runners use Claude Tag bundles, which are named sets of access such as connectors and allowed domains.

**Why doesn't PR Steward have the credentials from our bundle?**
Look at the bundle's **Where it applies** switches. PR Steward gets a bundle's credentials only when its own switch is on.

**A Claude Tag session reached a domain that none of our bundles lists. How?**
Bundles aren't the only grant. When an admin adds a domain or connector directly to Slack, a workspace, or a channel, Claude Tag sessions there can use it with no bundle involved. A connector set to **Everywhere** under **Assign access** on its page goes further and reaches other cloud sessions. Include both kinds when you check what sessions can reach.

**Can a session behind the proxy start a session in an Anthropic-hosted environment?**
No. Anthropic refuses some built-in session tool calls that send work outside the session's environment, and this is one of them.

**Will the proxy work on our IPv6-only network?**
It can't connect to IPv4-only hosts that your network reaches through NAT64.

**Which organizations can't use it?**
The proxy is unavailable with HIPAA enabled, with customer-managed encryption keys (CMEK), or with FERPA settings, which Claude for Teachers organizations have. Zero Data Retention, BAA, and CMEK agreements don't cover it. Self-hosted environments have availability limits of their own, including for Zero Data Retention, and those apply here too.